An approval that a user gave for `skill://refunds/SKILL.md` on one Model Context Protocol server says nothing about the identical address on another server, because the two skills are unrelated. Stored approvals, cached content, registry records and the tools or paths the model uses all need a two-part key: the host's identity for the originating server plus the `uri`. The Skills Extension (SEP-2640, Final, created 2026-04-23) makes this mandatory because skill URIs are server-scoped.